SSE is the streaming format on Claude Platform on AWS, identical to the format of the Claude API. Amazon Bedrock's `bedrock-mantle` integration streams with SSE as well, so that migration path keeps its format. The `bedrock-runtime` integration, which serves Converse and InvokeModel, differs: its streams use AWS EventStream.